# Skills in the Code tab of Claude Desktop

Skills extend what Claude can do, and the Code tab of the Claude Desktop app offers two ways to put them to work. Claude loads a skill by itself when the skill is relevant. A user can also call one directly, either by typing `/` in the prompt box or by clicking the **+** button and choosing **Slash commands** to browse the list.

That list draws on four places: built-in commands, the user's custom skills, project skills kept in the codebase, and skills supplied by installed plugins. After an entry is picked, it shows up highlighted in the input field. The user writes the task after it and sends the message in the normal way.

Which personal skills a session has depends on where the session runs. A local session reads them from `~/.claude/skills/`. An SSH session uses the same path, but in the home directory of the remote host, so a skill that exists only on the user's own machine is not read from there.

A second supply is the set of skills enabled for the user's claude.ai account. Both local and cloud sessions load these, with one exception: local sessions skip them when the organization sets `disableSideloadFlags`. The two session types also differ in how the supplies combine. A local session loads account skills in addition to the contents of `~/.claude/skills/`, while a cloud session loads account skills in place of that directory.